Working over SSH, or on a Linux machine with no display server, you can still complete OAuth sign-in to a Model Context Protocol (MCP) server for Claude Code. Connect using `ssh -t`, because one step involves pasting into an interactive terminal. An authorization URL gets printed for you to visit on your local machine, and the complete redirect URL from the browser's address bar is what you paste back. The command that notices the missing browser and switches to this flow is `claude mcp login`.